# Questions and answers: optional settings on Claude beta Messages API custom tools

A custom tool (`BetaTool`) in the beta Messages API has several optional settings beyond its required `name` and `input_schema`.

**Which setting keeps a tool out of the initial system prompt?**
`defer_loading: true` does that. A tool marked this way is loaded only once tool search returns it via `tool_reference`.

**How can tool input be received while it is still being generated?**
Set `eager_input_streaming` to true. The input parameters are then streamed incrementally, with types inferred on the fly instead of the full JSON output being buffered.

**The fine-grained-tool-streaming beta is active. Can one tool opt out?**
Yes. An explicit `eager_input_streaming: false` turns streaming off for that tool regardless of the beta.

**Are false and null equivalent for `eager_input_streaming`?**
No. Null is the default, and it leaves the behavior to be decided by the beta headers. False is an explicit instruction to disable streaming for the tool.

**What can go in `allowed_callers`?**
The array accepts exactly four strings: `"direct"`, `"code_execution_20250825"`, `"code_execution_20260120"` and `"code_execution_20260521"`.

**What does `strict` provide?**
When true, it guarantees schema validation on both tool names and inputs.

The definition below defers loading, disables streaming and lists two callers:

```json
{
  "name": "convert_units",
  "description": "Converts a length in meters to feet.",
  "input_schema": {
    "type": "object",
    "properties": {"meters": {"type": "number"}},
    "required": ["meters"]
  },
  "defer_loading": true,
  "eager_input_streaming": false,
  "allowed_callers": ["direct", "code_execution_20260521"]
}
```